**`400` responses caused by request limits**

`400` is the status that the Usage and Cost Analytics API returns when a report by project or project tag (beta, header `analytics-usage-cost-2026-08-24`) goes past a limit. One limit covers filters: a request can't filter by more than 20 tag values in total, and the fix is fewer values per request. Other limits cover grouping by project or project tag. When a grouping limit is broken, the error message states it, and the request has to be changed to fit.